**Decision guide: does Claude for Foundation Models fit the project?**

Claude for Foundation Models is Anthropic's Swift package (`anthropics/ClaudeForFoundationModels`) that makes Claude conform to the `LanguageModel` protocol of Apple's Foundation Models framework. Four questions settle whether it suits an app.

*Will the app talk to the model through `LanguageModelSession`?* If so, the package fits: `respond(to:)`, streaming, guided generation and tool calling work as they do with Apple's on-device model. A project that wants a general-purpose client for the Anthropic Messages API should look elsewhere, because this package is not one.

*Is the public surface enough?* It consists of the Foundation Models provider conformance and four configuration types that reach it. `ClaudeLanguageModel` is the entry point passed to a session, and `ClaudeModel` values identify the model, such as `.opus5_5` for `claude-opus-5-5`. The other two are `AuthMode` and `ClaudeServerTool`.

*Can the team work with beta software and best-effort upkeep?* The package is in beta, requires iOS 27, macOS 27, visionOS 27 or watchOS 27 (beta) and Xcode 27 (beta), and may change its APIs before general availability. It is provided as is and maintained on a best-effort basis. External contributions are not accepted, so a plan that depends on landing the team's own patches in the repository will not work.

*Is the license acceptable?* The code is released under Apache 2.0, with copyright 2026 held by Anthropic PBC.

An iOS 27 app that already uses Foundation Models sessions and wants Claude behind them is the intended case.